Oleg is about to publish a Claude Code plugin to his company's marketplace. Its server is written in Node.js and uses a few npm packages, so he has started drafting a README step telling users to run `npm install` after adding the plugin.

That step may be unnecessary. When a plugin is installed from a marketplace, Claude Code installs eligible Node.js package dependencies automatically at the point where it caches the plugin. The behavior has two conditions: the plugin is marketplace-installed, and the dependencies are eligible.

If Oleg's plugin does still need to install packages itself, it can do so without involving users, through a `SessionStart` hook that installs `node_modules` into `${CLAUDE_PLUGIN_DATA}`, the plugin directory that survives updates.